**Archive a Memory Store on Google Cloud (Anthropic managed)**

Google Cloud (Anthropic managed) exposes Claude's beta Archive a Memory Store endpoint under `claude.googleapis.com`. The URL contains the project, the `global` location and the workspace, followed by `invoke` and the usual `/v1/memory_stores/$MEMORY_STORE_ID/archive` path. Authentication uses a bearer token printed by gcloud. The call archives a memory store, a named container for agent memories, and the archive can't be undone.

```bash
curl https://claude.googleapis.com/v1/projects/$ANTHROPIC_GOOGLE_CLOUD_PROJECT/locations/global/workspaces/$ANTHROPIC_GOOGLE_CLOUD_WORKSPACE_ID/invoke/v1/memory_stores/$MEMORY_STORE_ID/archive \
    -X POST \
    -H 'Content-Length: 0' \
    -H 'anthropic-version: 2026-10-21' \
    -H 'anthropic-beta: agent-memory-2026-07-22' \
    -H "Authorization: Bearer $(gcloud auth application-default print-access-token)"
```